**How to prepare git and disks on a Claude Code self-hosted runner**

The Claude Code 2.1.345 notes (December 10, 2026) reported several changes to how a self-hosted runner handles git and its working folder. Work through them in this order.

**Step 1: Point git at the proxy's CA file.** This applies when the runner uses Anthropic-managed git behind a proxy that inspects TLS. A breaking change in effect since 2.1.283 meant `GIT_SSL_NO_VERIFY` might no longer be enough. Set `GIT_SSL_CAINFO` to the proxy's CA file (the path below is an example):

```
export GIT_SSL_CAINFO=/path/to/proxy-ca.pem
```

**Step 2: Test any stand-in `git` script.** What Claude Code passes to git changed in 2.1.345, and the change was marked breaking. If your own script named `git` sits in git's place and blocks whatever it doesn't recognize, both sessions and plugin installs can fail. Try one of each before upgrading every runner.

**Step 3: Give each session a new disk.** With `--push-outcome-on-release`, a session resumed on a kept disk can hold old copies of files. Committing them can undo a teammate's work. With the same flag, a slow push can hold its session for up to 15 minutes, and a runner needs at least 110 seconds to stop.

**Step 4: Check who edits the base folder.** On macOS and Linux, another breaking change narrowed who could edit a runner's `--base-dir`. Other sandboxed sessions had to start inside that folder, or allow it in user or managed settings.